**Same capabilities, smaller audience**

A group that moves sensitive work out of a public channel does not give up shared threads with Claude. Any member can still step into a thread to correct or continue it, Claude still draws on the channel's history and connected tools, and untagged replies and routines still work. This is how Claude Tag operates in a private channel: the channel work matches what a public channel offers, but it is available to members only.